Who owns a target company directly affects how complex a deal will be, and it also bears on integration considerations. For that reason, an acquisition profile built with the S&P Global plugin's tear-sheet skill (anthropics/financial-services repository) can report the percentage of founder or family control, details of any private equity (PE) sponsor, and how concentrated institutional holdings are. When the tools supply no ownership data, the block is left out altogether. In the skill's Corporate Development (Corp Dev) template, this compact, data-permitting block is section 7, the Ownership Snapshot.